**Q: I run brand ops. A missing legal footer is a real problem for us, while a slightly off blue barely matters. Can an image audit in Claude Cowork reflect that difference?**

Yes, if you tell Claude which rules are mandatory and which are tolerable. Put it in the prompt or in the project instructions, with wording such as "Legal copy is non-negotiable, but a hex within a few points of the guide is acceptable." Claude Opus 5.5 will then weight legal violations as high priority and near-miss colors as lower priority. The violation list arrives already sorted the way you would triage it, with the missing footers ranked above the slightly off blues.